**`approve_each_round`**

`approve_each_round` is a setting of the `/claude-api hillclimb` loop, the workflow that iteratively improves a Claude-powered app against a fixed eval. With it set, each round pauses before the eval runs: the user is shown the diff and a one-line rationale, and the loop waits for a yes. If the answer is no, the round counts as reverted, and the reason that the user gave is recorded in the round's `change.md` file.